**After changing `team` on a project, is a second request needed to learn its full set of labels?**

No follow-up read is needed. When you update project tags on a claude.ai project through the Admin API (beta, Claude Enterprise), the response holds all of the project's tags after the change, including those you didn't send. It is an object of type `project_tags`:

```json
{
  "type": "project_tags",
  "claude_project_id": "claude_proj_01KGp4eZNug9ri4kE35RSppq",
  "tags": {
    "cost_code": "CC-4410",
    "team": "research"
  }
}
```

Each entry in `tags` maps a tag key name to its value. With the Python SDK you can loop over the map directly:

```python
client = anthropic.Anthropic()

project_tags = client.beta.organization.apps.projects.tags.update(
    "claude_proj_01KGp4eZNug9ri4kE35RSppq",
    tags={"team": "research"},
)

for key, value in project_tags.tags.items():
    print(f"{key}: {value}")
```